Setting up client-side retries for refused Claude beta messages calls in PHP needs two imports from the Anthropic SDK: the middleware that performs the retry and the per-conversation state class. These are `RefusalFallbackMiddleware` and `BetaFallbackState`. There is only one location to remember, since both sit in the namespace `Anthropic\Lib\Middleware`.

```php
use Anthropic\Lib\Middleware\BetaFallbackState;
use Anthropic\Lib\Middleware\RefusalFallbackMiddleware;
```